**One line of company text where people type**

An operations manager wants employees to see the name of the current on-call team while they work in Claude Desktop. Pinned messages elsewhere go unread. Her company runs a third-party (3P) deployment on its own provider setup.

The 3P setting `sessionStatusLine` fits. Claude Desktop v4.4212.0 (2026-10-29) added it to show one line of text above the message box in Cowork, Chat and Code. The text is printed by a program that the app runs, so her IT team writes a small program that prints the team name.

Where that program lives matters. On macOS and Linux, the program and every folder above it must be writable only by root. On Windows, it must be in Program Files on the system drive. A script in an employee's own home folder does not meet these rules.